Someone who wants to handle Amplitude with the skill of an expert analyst can find a plugin for that purpose among the plugins in the Claude marketplace on claude.com. That plugin is called Amplitude. Its marketplace entry describes the goal in the words "Use Amplitude as an expert analyst," and the entry offers an install option along with a link for viewing the plugin's source.